**`client.organization().plugins()`: create, retrieve and update in the Anthropic Rust SDK**

`client.organization().plugins()` is the Anthropic Rust SDK resource for organization plugins. Three of its methods work on a single plugin, and awaiting any of the three returns a `Plugin`. Note that `retrieve` and `update` share one path and differ in the HTTP verb, with `update` sent as a `POST`.

| Method | Endpoint | Returns |
| --- | --- | --- |
| `create(PluginCreateParams)` | `POST /v1/organizations/plugins` | `Plugin` |
| `retrieve(PluginRetrieveParams)` | `GET /v1/organizations/plugins/{plugin_id}` | `Plugin` |
| `update(PluginUpdateParams)` | `POST /v1/organizations/plugins/{plugin_id}` | `Plugin` |